After moving a repository, a release manager changes which GitHub Actions jobs may obtain Anthropic tokens. She wants to see exactly which conditions are stored afterward.

The Claude API's beta Update Federation Rule endpoint (`POST /v1/organizations/federation_rules/{federation_rule_id}`) returns the rule with a `match` object, the conditions an external OIDC identity must satisfy. It has four fields: `audience`, `claims` (a map of names to strings), `condition` and `subject_prefix`.

```json
"match": {
  "audience": "audience",
  "claims": { "foo": "string" },
  "condition": "condition",
  "subject_prefix": "subject_prefix"
}
```

All populated fields must pass. Sending `match` replaces the whole object, so she should include every matcher she wants to keep and check the response. GitHub Actions is a shared issuer, so every update re-checks that the match constrains tenant identity through an identity-bearing claim, a prefix such as `repo:YOUR_ORG/...`, or a CEL condition on such a claim. The call requires an `org:admin` OAuth token, not an Admin API key.